**Q: Where's the correct spot for prompt caching's cache control when a Claude tool result or document holds several nested blocks?**

Put it on the parent. From May 1, 2025, the Claude API required cache control to be specified directly in the parent `content` block of `tool_result` and `document.source`, not on the blocks nested inside.

Placement on nested blocks had two outcomes under that rule. If cache control sat on the last block in `tool_result.content` or `document.source.content`, the API applied it to the parent block automatically, for backward compatibility. If it sat on any other block within those two fields, the request failed with a validation error. With three nested blocks, for example, marking the first or second was an error, while marking the third was moved up.